An administrator's LLM gateway, the proxy that Claude Code requests pass through, rejects some requests itself under a content policy. Each such rejection is followed by up to two repeats of the request, and she wants them to stop.

Those repeats are Claude Code's retries after a `400` or `422` whose body it doesn't recognize, on a request carrying `thinking` or `redacted_thinking` blocks from earlier turns: first the same body, then the body without those blocks. To disable both, she has developers set this variable, which requires Claude Code v2.1.334 or later:

```bash
export CLAUDE_CODE_DISABLE_REPLAYED_THINKING_PROBE=1
```

The setting has a cost. With the retries disabled, a conversation that the second retry would have recovered keeps failing until the developer starts a new session, so she should tell the team to expect that.